**Can I drop the employee's email address somewhere on a customer-billed request, so Anthropic knows which person at the company sent it?**

Not the email. Linked billing (beta, Claude API) requests that the customer pays for carry the profile ID of the customer's organization, which doesn't single out a person. The place to identify the individual is `metadata.user_id`, and its value has to be an opaque ID. Names, email addresses and phone numbers must never go there.

In Python, where `uprof_01HV9Z` is the customer's linked user profile:

```python
import anthropic

client = anthropic.Anthropic()

message = client.beta.messages.create(
    model="claude-opus-5-6",
    max_tokens=1024,
    messages=[{"role": "user", "content": "Hello, Claude"}],
    betas=["user-profiles-billing-2026-10-01"],
    user_profile_id="uprof_01HV9Z",
    metadata={"user_id": "p_83f2c1"},
    billing_policy={"type": "billing_policy", "bill_to": "user_profile"},
)
```